**Q: The eval finished. How do I look at what Claude produced in a readable way?**

Print the results as formatted JSON. In the Python evaluation pipeline from the Claude Academy course "Claude with Amazon Bedrock", `results` is the list returned by the main function, `run_eval`:

```python
print(json.dumps(results, indent=2))
```

You get an array of objects, one per test case execution. Each object contains Claude's output (`output`), the original test case definition (`test_case`) and the score (`score`). Two things to expect at this stage of the course: the outputs tend to be quite verbose because the prompt has no formatting constraints, and every score is the hardcoded placeholder 10 until real graders are built.